**My repo's project settings pin a model. Am I stuck with it, or can I use something else for a bit?**

You aren't stuck. In Claude Code, running `/model` inside a session overrides a model that was set in project settings or in managed settings, which are the ones an administrator controls. To move to Sonnet, for example, type:

```text
/model sonnet
```

The override doesn't replace the project or managed value. That setting reapplies in new sessions, so the next session you start goes back to the pinned model and you need to run `/model` again. If your organization restricts models with an `availableModels` allowlist, `/model` selections are still subject to that list.